**Where does the hash in a memory precondition come from?**

*I'm correcting an indentation rule in a Claude Managed Agents memory store and want the write to be safe against other writers. Do I hash my new text and send that?*

Send the hash of the memory as you last read it. The memory object that the Python SDK returns has a `content_sha256` attribute, and that value goes into the `precondition` on `memories.update`:

```python
mem = client.beta.memory_stores.memories.retrieve(memory_id, memory_store_id=store.id)

client.beta.memory_stores.memories.update(
    mem.id,
    memory_store_id=store.id,
    content="CORRECTED: Always use 2-space indentation.",
    precondition={"type": "content_sha256", "content_sha256": mem.content_sha256},
)
```

The dictionary names the type, `"content_sha256"`, which is the only one supported, and then gives the hash under the same key name. A mismatch returns `409` with `memory_precondition_failed_error`, and you should re-read the memory and retry. Memory stores, which keep text files across agent sessions, are in public beta.